Fatima, an operations lead and admin for a robotics company's prepaid Claude Console account, has been asked to turn on sharing of the team's Claude Code sessions with Anthropic. She expects a simple on/off switch and has set aside thirty seconds between meetings.

There is an agreement step to plan for. The sharing happens through Anthropic's Development Partner Program, which lets Anthropic use an organization's Claude Code sessions to improve its services, including model training. After an admin clicks "Join" in the Development Partner Program section under Settings > Privacy controls, they are asked to agree to Anthropic's Service Specific Terms for the Development Partner Program. These steps are meant for an admin whom the organization has authorized to enter into agreements. Participation can be disabled anytime, but previously shared data is retained for up to two years.